A system that merely relays or logs traffic between Anthropic and your proxy sees neither the MCP requests nor their credentials on that hop, and Anthropic's content delivery network (CDN) is one such system. An intermediary can still discard the traffic. Misrouting won't hand your request to a different customer's proxy. These properties come from the TLS session of a Claude Enterprise MCP tunnel, whose protection extends to that one hop and not to the hops before or after it.